Personalized follow-ups that used to take hours now take minutes for HubSpot's customer success managers working with Claude, according to the company's case study. The earlier constraint shaped who received attention. With an hour or more needed for each customer's personalized content, only key customers got it, and the rest of the book of business did not. That account of the period before Claude comes from Sarah Caruthers, a Senior Customer Success Manager at HubSpot.